Whenever a squad at a fitness wearable company starts a service, someone files a ticket asking an admin to let Claude work on the new GitHub repository from Slack. A backend developer wants a pipeline to handle it.

The Bundle repositories endpoints of the Claude Tag API (beta, Claude Enterprise organizations only) get and update the repositories of a Claude Tag Bundle, which grants access wherever it is attached in Slack. In the Python SDK:

```python
client = anthropic.Anthropic()

current = client.beta.organization.claude_tag.bundles.repositories.retrieve(
    "capp_011CZkZjLP1cWxj5EtMmdgbq"
)

result = client.beta.organization.claude_tag.bundles.repositories.update(
    "capp_011CZkZjLP1cWxj5EtMmdgbq",
    repositories=["acme-labs/*", "acme/api", "acme/web"],
)
```

The Enterprise Admin API key in `ANTHROPIC_API_KEY` needs `read:claude_tag` to read and `write:claude_tag` to change. Each added repository must be in a connected GitHub organization where Claude's GitHub App reaches it. An update removes whatever a sent list omits, so it must carry every current entry plus the new one.